A gym chain's dashboard lets managers ask questions such as "How many members joined in March, by branch?" The developer copies the membership spreadsheet into each prompt as text. Requests are large and the totals often disagree with the spreadsheet.

When Claude has to compute over a table, with sums, filtered counts, group-bys or date filters, the table should stay out of the prompt. Two Claude Platform features replace the pasting. The developer uploads the file with the Files API, then lets the model query it with code execution, so that code computes the March counts per branch.

Anthropic tested the approach on 25 aggregate questions over a 1,862-row public CSV. Claude Sonnet 5 answered 7 correctly with the table pasted in and all 25 with the file uploaded, at about a twelfth of the cost. Claude Opus 5 showed the same pattern. Neither approach used prompt caching.